**Asking a question about a multi-page deck through the Claude API**

A developer with a slide deck saved as a PDF can have `claude-sonnet-5-5` answer from both its words and its visual elements. In Python, open the file with mode `"rb"`, encode the bytes as base64, and decode the result to a UTF-8 string. That string goes into the first of two content blocks in one user message, and the question goes into the second. The first block is the Claude API's `document` type, and the second is the `text` type.

```python
import base64

with open("./documents/twilio_q4_2023.pdf", "rb") as pdf_file:
    binary_data = pdf_file.read()
base64_string = base64.b64encode(binary_data).decode("utf-8")

messages = [
    {
        "role": "user",
        "content": [
            {
                "type": "document",
                "source": {
                    "type": "base64",
                    "media_type": "application/pdf",
                    "data": base64_string,
                },
            },
            {"type": "text", "text": "What was Twilio y/y revenue growth for fiscal year 2023?"},
        ],
    }
]
```